**Whole messages arrive, but zero `event_start` events**

*Help a newcomer out. My Claude Managed Agents stream clearly works, since buffered events show up, yet I never see `event_start` or `event_delta`. What should I check?*

Check two things. First, confirm that this exact connection opted in to event deltas, the beta live text preview. The `event_deltas[]` query parameter applies per connection, not per session, so passing it on an earlier or different stream does nothing for this one. Second, the turn may never have touched the thread you're streaming. List the session's threads with `GET /v1/sessions/{session_id}/threads` to find which thread ran. The Python SDK call is:

```python
for thread in client.beta.sessions.threads.list(session.id):
    print(thread.id, thread.parent_thread_id)
```

The primary thread's `parent_thread_id` is null, and child threads have a non-null value.